**Q: Upgrading Claude Code across a Windows fleet to 2.1.331. We have `managed-settings.json` deployed, plus some old policy values in the registry. Anything to check first?**

Check the registry values before you upgrade. Claude Code 2.1.331 (November 23, 2026) changed start-up on Windows when managed settings are stored in the registry, and it told administrators to review those settings ahead of the upgrade for two reasons.

The first is precedence: a policy under `HKLM` (HKEY_LOCAL_MACHINE) outranks `managed-settings.json`, so a leftover registry policy wins over the file you deployed. The second is validity: a broken registry value can stop Claude Code from starting. Confirm that each value is well-formed and still reflects the policy you want.